**One connector per tunnel or per server? And what URL goes in it?**

Per server. Every MCP server behind a Claude Enterprise MCP tunnel gets its own custom connector in claude.ai. Build the URL from three parts: the route name, the tunnel domain shown on the tunnel's page, and the server's path. For example:

```
https://docs.abc123.tunnel.anthropic.com/mcp
```

Here `docs` is the route name, `abc123.tunnel.anthropic.com` is the tunnel domain and `/mcp` is the path. If you're deploying another install of a tunnel that already exists, skip any server that has a connector already, because it doesn't need a second one.